**When an MCP tool description must name its API**

If the caller builds the endpoint path, query string, or request body that an MCP tool sends, Anthropic's connector directory expects the tool's description to identify the API, either by link or by explicit name. A bare "Makes a request to the API" fails review, whereas "Queries the Slack Web API, see https://api.slack.com/methods" is accepted. Tools built for one purpose, which hit a fixed endpoint internally, are exempt. The tools that take this kind of freeform input, and therefore need the reference, are called custom query tools.